"Data gap vs real drop" is an item in the checklist for `incident-investigate`, a skill in Anthropic's claude-tag-oncall plugin. It warns that a throughput or success metric falling to zero has two possible meanings: the service stopped, or the agent or exporter that reports the metric stopped reporting. To tell them apart, the checklist calls for a second, independently collected signal for the same service, such as load balancer request count, a downstream consumer's intake or host-level CPU. When that second signal is flat-normal, suspicion falls on the metrics pipeline rather than the service.